A marketing platform gives its copywriting agent a brand style guide. The agent should consult the guide in every session and never change it. The developer has been relying on a prompt instruction saying so.

Attaching the guide as a memory store with `access: "read_only"` protects it. In a Claude Managed Agents self-hosted sandbox (beta), the SDK's `EnvironmentWorker` downloads the store under `/mnt/memory/` and adds its directory to the file tools' `read_only_roots`. Three things follow. The `write` and `edit` tools refuse changes under that directory. Nothing from it uploads. The memory-store endpoints also reject writes made with the session's `secret`, the per-session credential carried by the work item.

The agent receives `write` and `edit` refusals as tool errors, and these are the only memory errors that reach it. Mount and background-sync failures are logged instead. `bash` edits are not blocked locally, but they never sync.